# The Path of a Request Through Four Authorization Checks

The partner-built Zoom plugin for Claude (anthropics/knowledge-work-plugins) has an authorization-patterns reference that lays out a decision flow for requests arriving at a Zoom integration. As with its other patterns, including graceful degradation for partial permissions in chained API calls, the flow is an example for the developer's own backend and does not describe Zoom's internal authorization mechanisms. A request meets the checks in a fixed order.

**First: is a token present?** A request that carries no token is answered with 401 Unauthorized. The reference's list of common errors gives the matching entry as `unauthorized`, caused by no token being provided and fixed by including the Authorization header.

**Second: is the token valid?** If a token arrived but fails validation, the response is 401 Invalid Token. The common error `invalid_token` covers a token that has expired or been revoked, and the remedy is to refresh the token or re-authenticate.

**Third: does the token have the required scopes?** Scopes are the named permissions on an OAuth token, such as `meeting:read`. A valid token that is missing required scopes receives 403 Insufficient Scope.

**Fourth: is there access to the resource?** A request with the right scopes can still be refused at this point. A lack of resource access returns 403 Forbidden.

**Finally: the operation executes.** Only a request that has passed all four checks gets this far.

The status codes divide the sequence in half. The two checks on the token itself, presence and validity, fail with 401, while the two checks on what is permitted, scopes and resource access, fail with 403. Each failure ends the flow, so a request with an invalid token is never examined for scopes.